**Do both STS actions need a `Condition` block in a custom policy for Claude Platform on AWS, or just one?**

Anthropic's example policy conditions only `sts:GetWebIdentityToken`. It allows `sts:TagGetWebIdentityToken` on `"*"` with no condition, and gives the other action its own statement:

```json
{
  "Effect": "Allow",
  "Action": "sts:GetWebIdentityToken",
  "Resource": "*",
  "Condition": {
    "ForAnyValue:StringEquals": {
      "sts:IdentityTokenAudience": [
        "https://api.anthropic.com",
        "https://platform.claude.com"
      ]
    },
    "StringEquals": {
      "aws:CalledViaLast": "aws-external-anthropic.amazonaws.com"
    }
  }
}
```

The `aws:CalledViaLast` check means the token request is allowed only when the Claude Platform on AWS gateway makes it. The `sts:IdentityTokenAudience` check requires the request to name one of Anthropic's two audiences, `https://api.anthropic.com` or `https://platform.claude.com`.